Developers on a banking app team have started ignoring their AI reviewer because it comments on everything. The tech lead's scorecard says it is excellent, since it finds nearly every bug.

Deloitte avoids this blind spot by building code review cases with known defects and counting three things together: bugs caught, bugs missed and false alarms, meaning flags for issues that don't really exist. Carl Bennett, CIO of Deloitte Consulting LLP, explained that measuring only bugs caught can reward a model for raising every possible concern, while measuring only false alarms can make a model that says very little look good as it misses important defects. Deloitte found that Claude Opus 5.5 caught more of the known bugs while giving reviewers less noise to work through. Anthropic's article "How to evaluate new models: four best practices from six teams" reports both the method and the finding.